Fable and Mythos executors at versions 5.1 and 5.2 take advice only from their own families, at the same version or a later one. The executor is the model performing the task in the Claude API's advisor tool (beta), and the advisor is the model it consults. Claude Fable 5.2 and Claude Mythos 5.2 accept `claude-mythos-5-2` or `claude-fable-5-2`. Claude Fable 5.1 and Claude Mythos 5.1 accept those two IDs along with `claude-mythos-5-1` and `claude-fable-5-1`. Any other advisor makes an invalid pair and returns a `400 invalid_request_error`.